**I listed 40 skills in my subagent's `skills` field. Do all of them get loaded at the start?**

Not from Claude Code 2.1.295 onward. That release, dated October 8, 2026, capped what a subagent preloads from the `skills` field at 32 skills, and each skill is preloaded once, so repeating a name doesn't load it twice. With 40 distinct entries, some are not preloaded. Those skills aren't lost, though: a subagent that has the Skill tool can still invoke the rest. Either give the subagent the Skill tool or shorten the list to 32 or fewer.